A Claude Tag Bundle suits four situations. It gives Claude the same access in several Slack channels or across a workspace. It lets a pipeline grant teams their tools. It offers a way to take back access that a channel or workspace was given. It also allows the instructions for a set of tools to be updated. A Bundle is a named set of access, such as connectors and repositories, with optional instructions for Claude. The Claude Tag API for working with Bundles is a beta for Claude Enterprise organizations only.